**Is there a flag on the tool definition that makes a call async?**

*I keep looking for the moment a call "turns" async on the Claude Messages API.*

What decides it is your first answer to the call. After Claude sends a `tool_use` block, your application replies in the next `user` message with a `tool_result` block, which is called the first result. If that block carries `status: "running"`, the call is an async call. From then on it counts as running until its final result, meaning a `tool_result` without that status, is in `messages`. You also declare the wait tool in `tools`, so that Claude has a way to pause when it needs the outcome. Async tools are stable on supported models such as Claude Opus 5.5.